`isValidJID` is a format check in the chatbot example of the Zoom plugin, a partner-built Claude plugin in anthropics/knowledge-work-plugins. A JID is an address-style Zoom identifier such as `v1abc123xyz@xmpp.zoom.us`. The helper returns false for non-strings and for empty or blank strings, and otherwise accepts only two whitespace-free parts joined by a single @ sign.

```javascript
function isValidJID(jid) {
  if (typeof jid !== 'string' || !jid.trim()) return false;
  return /^[^@\s]+@[^@\s]+$/.test(jid);
}
```